Negotiated pricing has to be active for a second organization too when zero data retention (ZDR) covers your first one on Claude Models on Google Cloud (Anthropic managed). The second organization lives in a different Google Cloud project and has no ZDR arrangement, which makes it eligible for a Console setting that the ZDR organization can't take. The setting can never be disabled after you turn it on there. It's HIPAA readiness, enabled in the Claude Console.